Switching Claude to a different email address means moving to a new account and winding down the old one, since the address on an existing account cannot be changed at this time. The old account is closed in three steps. First, cancel the paid plan if you have one (Pro or Max). Second, have your phone number unlinked from the old account. Third, delete the old account, keeping in mind that deletion is permanent and ends access to saved chats.